**Q: Rules for naming a Claude Code plugin?**

The manifest reference in Anthropic's plugin-dev plugin sets these requirements for the `name` field in `plugin.json`, the plugin's manifest file:

- It must be unique across all installed plugins.
- It may use only lowercase letters, numbers and hyphens.
- It may not contain spaces or special characters.
- It must start with a letter.
- It must end with a letter or a number.

A name such as `git-workflow-automation` satisfies the character rules. Putting a hyphen first breaks the rule about starting with a letter, and putting one last breaks the rule about the ending. Uniqueness is a separate condition, so a well-formed name still has to differ from that of every other installed plugin.